**Q: I'm new to short video and all I have is a product and a vague note about what our audience cares about. Can the Instagram Reels Skills - Automations.app plugin help me get from that to real ideas?**

That starting point matches the `reels-concept-angles` skill. Its listing in the Claude marketplace names three possible inputs: a product, an audience insight or an editorial brief. Your product and your audience note each fit that list. From the input, the skill produces distinct Instagram Reels concepts, and each concept comes with a visible payoff, proof and production constraints. So the described output goes beyond topic suggestions: each idea states what the viewer sees as the payoff, what backs it up, and the limits on producing it.